A backend engineer on Ubuntu 24.04 has finished a feature branch. She wants a security check of just her changes, with a live display, and her team uses Bedrock as its provider.

The Claude Security plugin for Claude Code handles this through the `claude-security` command. She opens a terminal in the repository and runs:

```
claude-security --tui --provider bedrock --sudo --changes
```

`--tui` opens the full-screen view. `--provider` takes `anthropic`, `bedrock`, `vertex` or `foundry`. She includes `--sudo` because it is added on Ubuntu 24.04 and newer, and `--changes` limits the scan to the current branch's changes.

The command then asks her to accept the time and the token cost. Typing `y` accepts them, and typing `n` cancels the scan.